**Margin comments on a product spec: a Claude API story-writing companion**

The spec asks for four behaviours in long sessions. The engineer's comments concern the prompt cache, which lets a Claude API call skip reprocessing the unchanged start of the conversation and so shortens the wait for the first token.

> *"Users can switch the narrator's tone at any time."*

Possible, but not by rewriting `system` on the next request, which can restart the cache. We will send a mid-conversation system message, so the new instruction is appended and earlier content stays as it was.

> *"A 'careful mode' button applies more reasoning to a difficult scene."*

Effort is the setting for this. Changing it at the top level partway through a session can restart the cache, so the button should use per-message effort, the append-only alternative.

> *"Keep only the most recent chapters in context."*

As written, this implies our client trims the history on every turn, and each trim restarts the cache. Two server-side options restart it only at the moment they act: context editing when it clears older content, and compaction when it summarizes. With context editing we should clear enough at once to make each restart worth it, and check on the eval that early plot details are still recalled.

> *"Users can revise an earlier paragraph, and the story continues from the revision."*

Our code would be editing history that has already been sent, which can restart the cache. It also matters for preserved thinking, under which the API checks some history edits. Please schedule a preserved-thinking migration review, beginning with a lookup of which edits the API checks.